Minutes to tens of minutes is the typical cost of producing a batch of 50–200 candidate binder backbones, and at these sizes memory use stays well within a 40 GB card. Each candidate comes out as a model bound to the target and lands in `backbones/<batch>/`, built from three inputs: the prepared `target/` folder, the residues of the chosen site and a range of lengths. The binder-gauntlet step catalogue in anthropics/life-sciences lists this GPU stage as step 1, backbone generation.